# Rollback runbook: withdrawing browser sign-in from Claude Code

**Scope.** This runbook is for Claude Code in the terminal, managed from the Enterprise Admin Console, on a connection whose sign-in flow is `broker` (the operating system's Microsoft Entra identity broker), where **Allow Claude Code to sign in with the browser instead of the Entra broker** is on. Changing the behavior, deleting the stored sign-in and invalidating tokens are three separate actions.

**Turn the switch off.** The switch-off behavior returns the next time each developer starts Claude Code. With in-app Workforce Identity or in-app Entra ID sign-in, Claude Code still uses your connection, and the developer's own Google Cloud or Azure credentials sign model requests. With a gateway or an Amazon Bedrock proxy, Claude Code can't use the gateway or proxy, and after a developer signs in to the organization it doesn't start unless the computer sets a provider itself. This action revokes nothing, and the stored sign-in remains on the computer.

**Delete the stored sign-in.** Each developer runs this in their terminal:

```
claude auth logout
```

For a gateway or an Amazon Bedrock proxy, the browser sign-in is kept locally and includes a refresh token if Entra returned one. On Linux and Windows it is in the unencrypted file `.credentials.json`, except on some Windows computers that use Windows Credential Manager.

**Invalidate the refresh tokens.** Revoke the developers' sessions in Entra to make stored refresh tokens stop working. Warn people first, because the revocation reaches beyond Claude Code: it ends their other Microsoft sign-ins, and Claude Desktop asks them to sign in again.